**"Too big" seems to mean several things for images on the Claude API. Can someone untangle it?**

There are three independent checks per image.

The first is file size, measured after base64 encoding. The cap is 10 MB on the Claude API and on Claude Models on Google Cloud (Google managed), and 5 MB on Amazon Bedrock.

The second is pixel dimensions. The ceiling is 8000x8000 px, and a stricter one replaces it when a request carries more than 20 images.

The third is the model's native resolution, a long-edge limit plus a limit on visual tokens (28×28-pixel patches). Going over it normally triggers downscaling. Screenshots and zoom images returned to the computer use and browser use toolsets are rejected instead, and other images can be set to fail through the image block's `transformations` field.